**Q: I keep cranking effort on a Claude model that fails my eval's quality floor, hoping it eventually passes. How far should a cost search chase this?**

Stepping to higher effort after a fail is the correct move. When tier k fails at effort e, you presume that every lower tier also fails at e (the tier-monotonicity assumption) and move right in the tier × effort grid.

The limit depends on whether you have an incumbent, a cell that already passed at cost c*. With one, enter only cells projected under c*, and stop after one or two notches: quality is too weakly monotone in effort to chase further. Before the first pass there is no c*, so the top row's rightward walk is cost-unbounded by construction.